**Plugin root or project directory: resolving a helper's relative path**

Two common places to declare an MCP server in Claude Code lead to two different starting folders for its header-generating script. A plugin author can count on relative paths starting from the plugin's root directory. A team that declares the server in the project's `.mcp.json`, or a developer who adds it at local scope, gets the project directory containing that declaration instead. Both rules describe the working directory of `headersHelper`, the shell command Claude Code runs at connection time to obtain headers for the server.